**Q: My calendar isn't that full, yet I never get to my real work. Does Anthropic say anything about where the time goes when it pitches Claude Cowork?**

It does. Anthropic's Claude Cowork product guide argues that gathering context takes up much of the working day, and it gives three illustrations. A weekly update takes ninety minutes, and eighty of those go to finding things. Preparing for a meeting means opening the invite, the last three docs the attendees touched, and whichever Slack channel the project lives in. Catching up after a day off becomes a half-day project. The guide's summary is that "None of this is the work you were hired to do, but it's where the day goes."